**Three betas, one request: does header layout matter?**

On the Claude API itself, it makes no difference whether three experimental features are named on one header line or on three, because every copy of the beta header is read. Layout does matter on Claude Models on Google Cloud (Google managed), where just one copy is read and repeating the header fails to enable the rest. The layout that works in both places joins the names with commas in a single `anthropic-beta` header:

```http
anthropic-beta: feature1,feature2,feature3
```